**I've been tagging each broken conversation "Tier 1" or "Tier 3" in a spreadsheet for our Claude Mythos 5.2 migration. Right approach?**

Tag the causes instead. In a preserved-thinking migration, a severity tier (0 to 4) belongs to the kind of edit that makes replayed `thinking` blocks stop matching, and it doesn't describe any single conversation. A date re-rendered into the system prompt is Tier 1 (accidental) wherever it appears, and rolling truncation is Tier 3 (recurring). Give your spreadsheet one row per cause, rank the rows by tier, and use the amount of reasoning lost only to order causes that share a tier. Per-conversation counts remain useful: whether a conversation broke, and at which turn, tells you if a fix worked.